A broadband provider's support bot, built on the Claude API, is supposed to pass difficult conversations to a human. Every test case is a situation that needs a handover. After tuning, the bot scores 100%, and the call centre is flooded with customers who only wanted to reset a router.

The eval covers one direction only. A bot that always escalates scores perfectly on it, and one-sided evals produce one-sided optimisation. Both-directions coverage means pairing "does it escalate when it should" with "does it not escalate when it shouldn't".

The provider should add cases where the correct behaviour is to solve the problem without a handover, and grade an unnecessary escalation as a failure. The same pairing applies to search, tool use and refusals: testing that an agent searches when it should also requires testing that it holds back when it shouldn't.